`unauthorized_client` on a code exchange, when signing in with Claude (beta), has one cause that you can fix yourself. The person approved a request with `offline_access`, and **Offline access** was turned off afterward. Turn **Offline access** on again, then resend the same code while it is still unexpired, since this refusal leaves the code unused. If the error has some other cause, get in touch with your Anthropic account team.